**Q: What do I set as the expected audience? I see `anthropic-api` in `aud` on every token.**

Set it to your environment ID, not `anthropic-api`. The `aud` claim of a Claude Code session token is an array of strings that always contains `anthropic-api`, so matching that value doesn't tie a token to your environment. For sessions in self-hosted environments (public beta on Team and Enterprise plans), the array also contains the environment ID, in the form `ccpool_...`. It's the same value as the token's `ccr:pool_id` claim.

Reject any token whose `aud` lacks your ID; this check rejects tokens issued to other organizations' environments. The ID is shown in your environment's detail dialog on the **Cloud environments** admin page at https://claude.ai/admin-settings/cloud-environments.